# Stream or poll? Choosing how to follow a Claude Managed Agents session

A session in Claude Managed Agents is one run of an agent, and it produces events such as tool calls, messages and status changes. The Python SDK offers two ways to read them: `client.beta.sessions.events.stream`, which opens a server-sent events (SSE) connection, and `client.beta.sessions.events.list`, which you call repeatedly.

| | Streaming | Polling |
|---|---|---|
| When you see events | As soon as the server emits them | At the next poll |
| Connection | One long-lived SSE connection | None held open |
| Process restart mid-turn | Process must stay alive | Survives it |
| State | Cannot pause and resume across gaps | Stateless |

**Choose streaming** when the agent will work for more than a few seconds and you want live progress. Each tool call, partial message and state transition reaches you immediately, which is what you want while building a new workflow. Accept the risk that comes with it: a network blip can cut the connection mid-stream, and there is no clean way to pick up where you left off.

**Choose polling** for shorter tasks, or for production code that should not keep an HTTP connection open for a long time. It fits webhook handlers and queue workers well. In exchange, feedback arrives no faster than your poll interval, and a long turn looks like silence until it finishes.

**For production runs that may last minutes**, where the handler cannot hold a connection, skip streaming. Either poll with `events.list` or use the `session.status_idled` webhook.